Under the `performance-insights` skill in Anthropic's anthropics/commerce-agents repository, a target stated in the conversation or held in `recall_memories` turns a summary into a pace report. The merchant agent gives the figure so far, the share of the period elapsed, and what the rest of the period must average, all computed from returned figures. It must not supply a target the operator has not stated. The skill also has it recall the operator's stated seasonal patterns before calling a swing unusual, and save goals or patterns stated during the flow with `save_memory` so later summaries can pace against them.